With fine-grained tool streaming, a stable feature of the Claude API, a tool's input reaches your client while Claude is still writing it. The server neither buffers the input nor validates it as JSON first. Latency-sensitive applications are the intended users: for a large parameter, such as a document or a block of code, the first fragment shows up sooner. Since nothing is validated on the server, the streamed input can turn out to be partial or invalid JSON.